Marcus reviews his agent's output only after the run has ended. Today the diff is wrong, the stream is closed, and all he has is a saved session ID and the ID of his first prompt.

Those two values are enough, provided file checkpointing in the Claude Agent SDK was enabled for the run. The feature backs up files before Write, Edit, or NotebookEdit modifies them, and the UUID of a turn-starting prompt is the restore point. To rewind after the stream completes, Marcus does the following:

1. He resumes the session through the `resume` option with his session ID.
2. He enables checkpointing on the resumed session's options too (`enable_file_checkpointing=True` in Python, `enableFileCheckpointing: true` in TypeScript).
3. He sends an empty prompt, which opens the connection.
4. From inside the response loop, he calls `rewind_files()` or `rewindFiles()` with the checkpoint UUID.